The spreadsheet had grown a second tab. An airline's operations developer pulled Claude costs for each claude.ai project from the API, then typed in guesses for the one-off chats that dispatchers ran and for the Claude Code and Cowork sessions used by the tooling team, because none of that work lived in a project.

Chat and session tags replace the guessing. They label work done outside claude.ai projects, in chats and in Claude Code and Cowork sessions, with a tag such as a cost code. A Usage and Cost Analytics API report can then count that work by tag along with the airline's projects, so both kinds of spending arrive in one report.

These reports are in beta and are offered to eligible Claude Enterprise organizations. The beta header is `analytics-usage-cost-2026-08-24`.